A data scientist wrote a Claude Code skill that ships with helper files beside it, and he needs its instructions to point at its own folder without hard-coding a path. His plugin also lives in one folder of a larger repository. Claude Code 2.1.69 added an answer to each problem. The `${CLAUDE_SKILL_DIR}` variable lets a skill reference its own directory in SKILL.md content, so he writes the variable where the folder path would go:

```
${CLAUDE_SKILL_DIR}
```

For the plugin, the release added the plugin source type `git-subdir`, which points to a subdirectory within a git repo. He can use it to point at the one folder that holds the plugin.